The `version` attribute is exported by the `anthropic_beta_agent` resource of the Anthropic Terraform provider (beta) so that it can be used for pinning. It exists because Claude Managed Agents agents are versioned on the server: every change to the resource, which bundles a model, a system prompt, and tools, publishes a new server-side version of the agent.